A company that sells quoting software to landscapers got into a beta on Claude Platform on AWS for its staff's internal knowledge bot. Sales now wants to route paying landscapers' requests through the same setup and advertise it.

That plan needs permission first. Enterprise Frontier Safeguards (EFS), in beta, is for an organization's internal use only, unless Anthropic approves the company to offer EFS to its customers. Until that approval exists, the landscapers' traffic stays off EFS.

Approval also changes one detail. Access Transparency, the record of Anthropic personnel access to the data it covers, normally turns on per workspace on Claude Platform on AWS, when EFS is turned on or a customer-managed key is attached. A company that offers EFS to customers gets different Access Transparency rules, and those apply only in the organization that carries its customers' traffic.